A subscriber has closed her account on a book-club hosting service, and the cleanup routine reaches the store that held her Slack login for the discussion agent. The developer expects to assemble a request object, as the earlier setup calls required.

Archiving is shorter than that. The store is a Claude Managed Agents vault, which keeps credentials for MCP servers, and the Anthropic Java SDK's beta client archives it in one call whose argument is the vault's ID:

```java
client.beta().vaults().archive(vault.id());
```

No params builder appears in the call. The ID is the value of the form `vlt_01ABC...` that `client.beta().vaults().create(...)` returned when the subscriber's vault was made. If the service saved that value next to her account record, the cleanup routine looks it up and passes it to `archive`.